Claude Code Action, the Claude Code action for GitHub pull requests and issues, gives Claude access to GitHub APIs and to file operations. Its README labels this feature flexible tool access. The set is not fixed at those two categories, since additional tools can be enabled via configuration. The project is hosted at anthropics/claude-code-action.